Failing the prefix check on Claude Sonnet 5.6 produces, by default, a 400 error that says the block is "bound to a different conversation". The Messages API runs this check when a request sends a thinking block back, and it confirms that everything ahead of the block is the same as before. Three things are covered: the system prompt, the tools, and every earlier message. A change to any one of them is enough for the request to fail.